**Q: What does a single cell in the WACC vs terminal growth table calculate under Anthropic's dcf-model skill?**

Each cell recomputes the implied share price from its own row and column headers. The dcf-model skill in the anthropics/financial-services repository uses cell B88 as its example: WACC comes from the row header `$A88` (8.0%), and terminal growth comes from the column header `B$87` (2.0%). The formula structure is:

```
=([SUM of PV FCFs using $A88 as discount rate] + [Terminal Value using B$87 as growth rate and $A88 as WACC] - [Net Debt]) / [Shares]
```

It adds the present values of free cash flows at that WACC to the terminal value at that growth and WACC, subtracts net debt and divides by shares. The recommended approach references the main DCF calculation while substituting these two values.